clinical-note-extract, a skill in Anthropic's experimental Claude for Healthcare plugin, records the assertion of each finding on three independent axes, following the ConText/ShARe model. The `presence` axis takes present, absent or possible. The `temporality` axis takes current, historical or hypothetical. The `experiencer` axis takes patient, family_member or other. These three values sit in the extracted record next to the finding's value and its verbatim source span from the clinical note.